**How would I confirm that our MCP server turns down tokens meant for someone else? Keycloak issues them for agents in a self-hosted Claude Managed Agents deployment.**

Use the mapper URL change, which covers the test with another audience. Each client scope in the realm has an **Audience** mapper with the MCP server's URL in **Included Custom Audience**. Change that URL in every scope's mapper, then have your test agent (one whose user holds every scope's role) call a tool. The session's deployment log must have `did not accept`. Undo the change and confirm that the same call works. Each call needs a new session and a vault credential with every scope. This change can stop any agent, so when you repeat it after an upgrade, do so while no agent works.